After two days of back-and-forth about a venue change, an event planner's Slack thread has grown past anything she can skim. Decisions, half-answered questions and side remarks are all mixed together, and she needs a clean list of who does what.

With Claude Tag, Anthropic's product for using Claude in Slack, she types @Claude in that thread and asks it to organize the chat into action items. Claude can be tagged into any thread or channel, no matter how long or messy, and it picks up the context everyone there already shares. It reacts to that context, to decisions and to open questions, so she does not have to retell the history.

Anthropic gives other example requests of the same kind: asking Claude to run the numbers or to file a ticket.